Grouping similar work looked tidy to a driving school's developer, whose bot sorts Claude's requested steps so that all clicks run first and all typing second. Lesson times and instructor names now pile up in the last field of the desktop scheduler.

The computer use tool (`computer_toolset_20260801`) on the Claude API lets a model such as `claude-opus-5-6` return a batch action, several `tool_use` blocks in one response. Their sequence in `content` is the sequence to execute. Later steps usually depend on earlier ones: `type` enters text wherever the preceding click placed the focus.

That dependency is also the reason to stop at the first failure. If a click fails, the bot must leave the remaining blocks unrun. Each of them still needs a `tool_result`, with `is_error: true` and the text `Not executed: an earlier computer action in this turn failed.`